Priya has just been made head of security at a logistics company, and her board asks whether any AI developer has published practical advice on defending against attackers who use AI. She wants something grounded in real work on real systems.

Anthropic's post "Preparing your security program for AI-accelerated offense" fits that request. It offers what Anthropic calls an initial set of recommendations for shoring up defenses, along with practical tips. The advice comes from what Anthropic's security teams and researchers observed and learned while using frontier AI models to secure real codebases and systems.

Priya should present it to her board as a first version. Anthropic said it would update the guidance as it and its Project Glasswing partners continued their cybersecurity work; Project Glasswing is Anthropic's effort to apply Claude Mythos Preview to defense.